**Udemy Business plugin for Claude: it's just one course search tool, right?**

No, it provides five tools, and course search is only one of them. The Udemy Business plugin in the Claude plugin marketplace lists these tools:

```
search_courses
search_learning_paths
search_lectures
search_labs
get_course_curriculum
```

Four of the five names begin with `search_`, and they refer to courses, learning paths, lectures and labs. The fifth, `get_course_curriculum`, is the only one whose name begins with `get_`, and it refers to a course's curriculum. The plugin, which Udemy calls Udemy Business MCP, is listed under the tagline "Search and explore skill-building resources."